**Worked Example: From a Recorded Stream to Downloaded Clips with the Restream Plugin**

Suppose a user has finished a live broadcast and wants shareable clips from it. Restream, a live-streaming plugin in the Claude marketplace, covers this job. According to its listing, the plugin turns video into shareable clips and lets the user browse the generated clips and download them. This example matches each stage to the tools whose names fit it.

**Choosing the video.** The listing names three kinds of input for clips: event recordings, stored videos and public video URLs. This user's input is an event recording, so the matching tool is `list_user_recordings`. Had the video been a stored file, `list_user_storage_files` would be the tool to look at. A user who also wants the whole recording has `get_recording_download_url`.

**Making the clips.** Clip work is organized around what the tool names call a clips project. The tool for starting one is `create_user_clips_project`.

**Browsing the results.** Two tools cover this stage. `list_user_clips_projects` is named for listing a user's clips projects, and `get_user_clips_project_details` is named for the details of one project.

**Downloading.** The last of the four clip tools is `create_user_clip_download`, which matches the listing's promise that generated clips can be downloaded.

In order, the tools in this example are:

```
list_user_recordings
create_user_clips_project
get_user_clips_project_details
create_user_clip_download
```